Unit tests are the only job of an agent working on a greenhouse irrigation controller's code. Everything it needs is in the repository, so searching or fetching web pages is unnecessary. The developer considered dropping the built-in tools entirely, but the agent still needs the rest of them.

Claude Managed Agents lets one toolset entry set a default and then override individual tools. In Python, the `agent_toolset_20260401` entry in the agent's `tools` list looks like this:

```python
{
    "type": "agent_toolset_20260401",
    "default_config": {"enabled": True, "permission_policy": {"type": "auto"}},
    "configs": [
        {"name": "web_fetch", "enabled": False},
        {"name": "web_search", "enabled": False},
    ],
}
```

`default_config` keeps the toolset on with the `auto` permission policy, and `configs` switches off the two web tools by name. Both run on Anthropic's servers, and `unrestricted` networking does not limit them, so they are best turned off unless a job needs the web.